# Questions about critical paths for Claude Code users on Windows

**What is a critical path?**
It is a directory that Claude Code protects from `rm` and `rmdir`. The general list has the filesystem root, direct children of the root (such as `/usr`, `/etc`, or `/data`), your home directory, and your working directory along with its parents.

**What does Windows add?**
Drive roots and their top-level directories are critical, for example `C:\` and `C:\Windows`.

**Do other spellings of those paths count?**
They do with Claude Code v2.1.292 or later. `\\?\C:\` and `\\localhost\C$` are treated as `C:\`, and the 8.3 short name of your home directory, such as `C:\Users\LONGNA~1`, is recognized as critical.

**Why is a volume GUID path flagged when it ends in a build folder?**
Consider this command:

```bash
rm -rf '\\?\Volume{GUID}\work\build'
```

The path names a volume by GUID and gives no drive letter, so it could be a critical path. This check also needs v2.1.292 or later.

**What about a target made only of backslashes?**
`rm -rf "\\"` is flagged. Git Bash on Windows takes a lone backslash to mean the root of the current drive, and Claude Code applies the check on every platform for that reason.

**Does the same check handle PowerShell and `cmd`?**
No. `Remove-Item` in PowerShell and the `cmd` removal built-ins go through their own checks, distinct from the one for `rm` and `rmdir`.